Project deletion in the new projects experience also deletes sessions. If a user deletes the project, the sessions belonging to its conversation and its threads are removed with it. If the deletion is made through the Compliance API, the project's remote sessions are removed as well. Claude Enterprise organizations read these sessions from the remote session endpoints, which stop returning a session after it is deleted.